The 2026 State of AI Agents Report from Anthropic includes a survey table on coding agents broken down by company size. Use of coding agents across the software development lifecycle (SDLC) was 73% at startups and SMBs, 86% at mid-market companies and 91% at enterprises. The table also records organizations that said they used no AI agents at all, coding or otherwise: 14% overall, and by size 27% of startups and SMBs, 15% of mid-market companies and 9% of enterprises.